The MongoDB Atlas plugin for Claude includes a feature called "Manage Atlas infrastructure". With it, a user can create and upgrade clusters, manage database users, and manage IP access lists. The same feature lets the user inspect cluster metadata across their Atlas projects and organizations. These infrastructure tasks sit alongside the plugin's data features, so Claude can work on the Atlas setup as well as on the documents stored in it.